How can a developer steer the total size of an agent turn that runs through ten tool calls? Lowering `max_tokens` in the Claude Messages API won't bound it, because that value applies to one request at a time and the loop sends many requests. On Claude Sonnet 5.5, for example, interleaved thinking can add reasoning after any tool result along the way. What covers the entire turn is a target handed to Claude, and the feature that supplies it is the task budget.